Authenticating a Claude Agent SDK session with an organization OAuth login, a directly configured API key, a `user_oauth` Anthropic profile, or another qualifying credential can bring in settings that no SDK option turns off. On an eligible configuration, they are fetched even when `settingSources` in TypeScript or `setting_sources` in Python is an empty array. These are server-managed settings, and control over them belongs to an Owner in the Claude organization.